The wage-hour-qa skill in Anthropic's employment-legal plugin (anthropics/claude-for-legal) hands off one common question to another skill. When a user asks "Can we classify this person as a contractor?" and the facts are not already clear, it routes to this command:

```
/employment-legal:worker-classification
```

On classification tests generally, wage-hour-qa points to the worker-classification skill and notes that the applicable test depends on jurisdiction and purpose.